**Upgrade note: Compose edits that a new self-hosted Claude Managed Agents release does not carry over**

One reason to upgrade a self-hosted Claude Managed Agents server is that it rejects a setting shown in Anthropic's self-hosted documentation. Upgrading is the remedy for that. On Docker Compose, the upgrade replaces `docker-compose.yml`, so credential-related edits in the old copy must be repeated in the new one before its stack starts. This note covers those edits only, not the full upgrade procedure.

**Variables you added.** Look at the `environment:` list of the `cma-server` service in the old file. That list determines which variables reach the server container; anything not on it stays outside. Add each of your extra names to the new file's list, and make sure that each has its value in `.env`.

**Files you mounted.** A credential stored as a file lives beside `docker-compose.yml` and has an entry under `x-server-mounts`, for example:

```yaml
- ./gcp-key.json:/etc/cma-server/gcp-key.json:ro
```

Add the entry again. The part after the first colon is where the container finds the file, and that path is the value used in `.env` or in the setting that names the file.

**The command that applies them.** Run `docker compose up -d`. A restart does not reread `.env`.

**Adding the setting you upgraded for.** `cma-server.example.yaml`, at the top of the archive, annotates the common keys. Put the setting in `compose.config.yaml`, run `docker compose restart cma-server` from that directory, and verify `healthy` in `docker compose ps cma-server`. The restart command succeeds even for a server that fails to start.